A program manager at a federal agency receives a request from the inspector general's office for figures on how staff have been using the agency's AI platform. She asks the IT team what an export would contain and where employees' chats are actually kept.

In Claude for Government, Anthropic's platform for federal and state agencies, usage exports are metering data only. Anthropic gives the reason: agencies can answer ATO (authorization to operate) and IG (inspector general) requests without moving sensitive material. Conversation history is kept apart from those exports, because it stays local on the agency-managed device. The manager can answer the request with the usage export, while the conversations remain on the employees' agency-managed machines.